`OutputConfig` is the type that carries the effort level in the Rust SDK for the Claude API, which is in beta. Its `.effort()` setter takes an `EffortLevel` value such as `EffortLevel::High`, and the finished config is attached to a `MessageCreateParams` request through `.output_config()`. Import `OutputConfig` and `EffortLevel` from `anthropic::types::messages`.

```rust
use anthropic::types::messages::{EffortLevel, OutputConfig};

let params = params.output_config(OutputConfig::new().effort(EffortLevel::High));
let message = client.messages().create(params).await?;
```